**Q: How do I actually run my agent in an Agent SDK workshop breakout after making changes?**

Use the workshop's command with the name of your breakout in place of `<name>`:

```
./workshop breakout <name>
```

In Anthropic's Agent SDK workshop (`anthropics/agent-sdk-workshop`), a breakout is an exercise where you assemble an agent from pre-built tools and sub-agents, and its working loop has two steps. First you edit `config.py`, the file with your component picks and system prompt. Then you run the command above and see how the agent behaves. Each further round is another edit to `config.py` followed by another run. The breakout's `run.py` is the entry point and stays untouched.